**Can my MCP server hand Claude a document, or is it limited to running actions?**

Yes, it can offer data as well. In the Model Context Protocol (MCP), data that a server makes available, such as a document, is called a resource. Both Claude Code and the Claude app list an MCP server's resources in a menu. A person picks one from that menu and attaches it to a message, and the data arrives along with what they wrote. A company whose MCP server books meeting rooms, for example, can offer a workshop agenda as a resource so that whoever is booking the rooms can attach it.